Defining tools for Claude and running them during a conversation took less effort in two SDK languages after September 17, 2025. Developers using Anthropic's TypeScript SDK or Python SDK gained a tool runner to handle tools in conversations automatically, plus input validation that was type-safe. These additions shipped as a beta under the name tool helpers.